**Compaction in the Claude API**

Compaction (`compact_20260112`) is a context-management feature of the Claude API that distills the contents of the current context window into a summary so that a long-running agent can continue. It operates on the whole conversation, which means it addresses all in-session context growth, whether from tool results, the model's reasoning or user messages. The cost is fidelity: verbatim detail is compressed into the summary, and obscure specifics may be lost. Compaction works inside the current window, while cross-session persistence is the job of the memory tool.